**For an oversized job I run a separate Claude Opus 5.5 session on every piece. Any cheaper layout that keeps the quality?**

Splitting is the right start: work larger than one context window should be divided into parts, with one session or one subagent per part. The subagent version may save you money.

On Anthropic's internal defect-search benchmark, Claude Opus 5.5 acting as orchestrator over Claude Sonnet 5.5 subagents scored about the same as one Claude Opus 5.5 session per part at its default effort. It cost about a third less. You can set this up with multiagent orchestration in Claude Managed Agents, where each agent has its own model. Measure it on your own workload, since how cleanly tasks split changes the numbers.